A bike-share operator's status page should show the longest current wait for its maintenance-scheduling agent. The Java developer has been storing submit times in her own table and subtracting them from the clock.

The work queue statistics of a self-hosted Claude Managed Agents environment (beta, header `managed-agents-2026-04-01`) already carry that starting point. `oldest_queued_at` is the timestamp of the oldest item still in the queue, whether it is waiting to be claimed or a worker has claimed it without acknowledging it yet. It shows how long that item has waited.

In Java she calls `client.beta().environments().work().stats()` and reads `oldestQueuedAt`, a spelling that PHP shares; C# and Go use `OldestQueuedAt`. Her page must also handle the case with no such item. Java gives `Optional.empty()`, the raw JSON has `null`, Python and Rust give `None`, Ruby gives `nil`, and Go gives `""`.